An animal shelter converts adoption inquiries into JSON with Claude Sonnet 5.5. Its developer read Anthropic's general schema rules for structured outputs (the Claude API feature that takes a JSON schema for the response) and is puzzled that fields arrive in a different sequence than expected.

In those rules, the order of properties and the schema compilation behavior describe only models later than Claude 5.5. The 429 error covered under schema compilation is the exception and applies to all models, so the app should handle it.

Claude Sonnet 5.5, like other Claude 5.5 and earlier models, writes properties in the order the schema lists them, required or optional. It can skip an optional property and can't return to it after writing a later one, so list optional properties last. For compilation on this model, the API builds a grammar and caches it for 24 hours from last use.